An analytical chemist has budget to stress-test only a handful of spots on each designed binder and wants to choose the ones most likely to hurt binding if they change chemically.

The binder-gauntlet back-tests in Anthropic's anthropics/life-sciences repository give her a priority. They counted labile Asn/Asp motifs, meaning Asn-Gly, Asn-Ser, Asp-Gly and Asp-Ser sites, across the 15 reference proteins with a complex structure, and found that 4 of the 31 sites (13%) sat in the binding interface. An interface residue is defined there as one that loses at least 1 Å² of accessible surface when the partner is present.

The back-tests page says a design that places such a site in its predicted interface carries a modification risk that touches binding. She should list those four motif types in each design, mark the ones in the predicted interface, and stress-test them first, or have them designed out while it is cheap.